**Q: We run Claude Opus 5.6 through Google Cloud and would pay more for quicker responses. Is there an option for that, and does it matter whether we're on the Anthropic managed or Google managed version?**

Fast mode does this: it gives faster output at premium pricing. For Claude Opus 5.6 it is available on both offerings, Claude Models on Google Cloud (Anthropic managed) and Claude Models on Google Cloud (Google managed). You turn it on by setting `speed: "fast"`, shown here as a request fragment:

```json
{
  "speed": "fast"
}
```

On the Google managed offering, you set the field on a Messages API request, and Google Cloud sets the prices. Check Google Cloud's rates when budgeting for fast mode there.